**If my update call only mentions the write list, does the Claude Tag Bundle's read-only list get wiped?**

It stays as it was. In the Claude Tag API (beta, Claude Enterprise organizations only), a repositories update overwrites each list that the request includes and keeps any list that it omits.

The list you do send is replaced whole. If the write list holds `acme-labs/*` and `acme/api`, adding `acme/web` in Python takes all three entries:

```python
client = anthropic.Anthropic()

result = client.beta.organization.claude_tag.bundles.repositories.update(
    "capp_011CZkZjLP1cWxj5EtMmdgbq",
    repositories=["acme-labs/*", "acme/api", "acme/web"],
)
```

Because `read_only_repositories` isn't passed, that list is untouched. Any repository left out of `repositories` is removed, including one that somebody added in claude.ai after you read the list.